**Expired, unflagged, or unlisted messages in the Safety Cases API**

A message that has expired, has stopped being flagged, or appears in none of your Safety Cases can stay unreadable. On Claude Platform, Claude Platform on AWS, and Claude Models on Google Cloud (Anthropic managed) alike, these are possible reasons for a lasting 404 on some requests to read flagged messages through the Safety Cases API. Not every such 404 lasts, so verify the request against the limits on message reads and retry later before turning to another way of investigating the message.